In an interactive fiction game, narration from Claude appears word by word. Occasionally a paragraph stops halfway with an error, yet the developer's HTTP monitoring shows a 200, and no second attempt was made.

This is how streaming works on the Claude API. By the time a stream starts, the API has already returned HTTP 200. An error that occurs afterward is therefore sent as an error event, a message inside the stream itself. The SDK doesn't retry the request in that situation, so the game decides what to do with the half-finished paragraph.

With the latest Python SDK, the event reaches the game as `anthropic.APIStatusError`. The developer wraps both `client.messages.stream(...)` and the loop over `stream.text_stream` in `try`, then inspects `e.type` for a value such as `overloaded_error`. Logging from that handler records failures that the 200 status hides.